An AWS customer who wants Anthropic-operated Claude access billed through AWS Marketplace needs four things in place: a finished sign-up on the AWS Console service page, a completed Anthropic organization setup, a recorded workspace ID, and a sign-in to the Claude Console. Those items, in that order, make up the four phases of setting up an account on Claude Platform on AWS.